# Worked example: a topic brief on indemnification

Suppose a commercial counsel wants to know how the company has handled indemnification clauses in vendor agreements. The counsel uses the `/brief` skill from the legal plugin in Anthropic's anthropics/knowledge-work-plugins repository. Of its three forms (`/brief daily`, `/brief topic [query]` and `/brief incident [topic]`), the second produces a research brief on a specific legal question:

```
/brief topic indemnification clauses in vendor agreements
```

Had the counsel typed no mode, the skill would direct Claude to ask which type of brief was needed.

**Search.** Claude is instructed to accept the query and search what is connected. That means documents (internal memos, prior analyses, playbooks, precedent), email for earlier communications on the topic, chat for team discussions, and the CLM, or contract lifecycle management system, for related contracts or clauses.

**Synthesis.** The findings go into the Topic Brief template, which has seven headings:

1. Summary, an executive summary of 2-3 sentences
2. Background
3. Current State, the organization's present position based on available documents
4. Key Considerations
5. Internal Precedent
6. Gaps
7. Recommended Next Steps

If the CLM were unavailable in this example, that fact would belong under Gaps, which records missing information and unavailable sources.

**Limits.** The brief synthesizes only what the connected sources hold and does not substitute for formal legal research. The skill tells Claude always to note the limitations of the sources searched. If the indemnification question required current legal authority or case law, Claude is to recommend a legal research platform, such as Westlaw or Lexis, or outside counsel.